Listing models or message batches on the Claude API doesn't work the way listing sessions in Claude Managed Agents (beta) does. Most Managed Agents lists return `next_page` and accept it back as `page`. Models, Message Batches and several Admin API endpoints return `first_id`, `last_id` and `has_more` in its place, and the request parameters they take are `after_id` and `before_id`. A client that covers both areas has to support both cursor schemes.